**What does `"jwks": {"type": "discovery"}` actually make Anthropic do when the issuer is Okta?**

It tells Anthropic to locate the signing keys itself. In discovery mode, Anthropic reads Okta's `.well-known/openid-configuration` discovery document, takes the `jwks_uri` advertised there, and fetches the JWKS (JSON Web Key Set) from that address.

This is the mode to use for an Okta federation issuer in Claude API Workload Identity Federation, with `issuer_url` set to your Okta custom authorization server URL:

```json
{
  "name": "okta-prod",
  "issuer_url": "https://acme.okta.com/oauth2/aus1a2b3c4d5e6f7g8h9",
  "jwks": { "type": "discovery" }
}
```

These values can be entered in the Claude Console wizard or sent to the Admin API. The org authorization server won't work as the issuer, because Okta publishes no signing keys for its tokens.